**Troubleshooting: an MCP tool stalls after asking the user to authorize a third-party service**

*Applies to Model Context Protocol (MCP) servers on the 2026-07-28 specification that use URL mode elicitation, in which the user is sent to a web address, for third-party OAuth.*

**Symptom: the user refused or closed the prompt, and the server has no path for it.** Servers SHOULD NOT count on elicitation succeeding every time. Handling is mandatory (MUST) for a decline, a cancel, and a client that fails to process the request. A refusal arrives as:

```json
{
  "action": "decline"
}
```

A dismissal arrives as `"action": "cancel"`. A server might offer alternatives after a decline and prompt again later after a cancel.

**Symptom: authorization finished in the browser, but the tool has not run.** Compare the implementation with the specification's non-normative example. There the first `tools/call` returns an `InputRequiredResult` holding an `elicitation/create` request in `mode: "url"` and a `requestState`. The third-party API call happens once the user retries and the client resends `tools/call` with the `ElicitResults` and the `requestState`.

**Symptom: the server cannot tell which elicitation a retry refers to.** Alongside the URL that starts the flow, the server can send `requestState`. It is optional, and it encodes information about the elicitation request and the user if needed.

**Symptom: later calls find no token.** The user authorizes directly with the third-party authorization server, which redirects to the MCP server. Storing the tokens securely, bound to the user's identity, is the MCP server's job, and future requests reach the third-party resource server with those stored tokens. Check that the storage step ran.